A scope's enable switch in Claude Tag (Claude working in a team's Slack channels) stops Claude Tag in that scope when turned off. A scope is the organization-wide Slack page, a workspace or a channel. The switch does not override explicit settings below it: a workspace or channel with its own On setting stays on even while the scope above is off. On the Enterprise plan, launching Claude Tag setup for a single workspace turns on that workspace's own switch. Team plans usually show one switch and no per-scope ones.